A coding assistant measures each conversation's size before sending it, to decide when to trim history. One day the measuring step itself fails, before any reply is requested:

```text
messages.1.content.0: Invalid `signature` in `thinking` block. The block is bound to a different conversation.
```

The developer had wrapped only the generation call in error handling. On the Claude API, token counting can return this 400 error just as a Messages request can. It means a thinking block failed the prefix check: something ahead of it changed after Claude wrote it, or a thinking block between others was omitted or moved. Retrying an identical request won't help, since the history still contains the change.

To get counts again, send `thinking.block_binding.prefix_mismatch_behavior` set to `"drop_block"` with the header `anthropic-beta: thinking-binding-controls-2026-08-01` on the counting request. The lasting repair is append-only history handling.